**Where the $0.25 cache read rate applies**

A cost estimate that applies one cache read multiplier to every Claude model will be wrong, because the rate varies from model to model. Take a base input price of $10 USD per million tokens: at 0.025x, a million tokens read from the prompt cache cost $0.25 USD. That lower multiplier arrived on September 1, 2026, a date when other models charged 0.1x of base input, and it came with no change to cache writes. The models that carry it are Claude Fable 5.1 and Claude Mythos 5.1.